**Can a Claude API federation rule verify which AWS account a token came from, separately from the role ARN?**

Yes, you can pin the account ID on its own. The token's `https://sts.amazonaws.com/` claim has an `aws_account` field. A Workload Identity Federation rule can match that field with a `condition` written in CEL (Common Expression Language).

The benefit is a second check that guards against a misconfigured `subject_prefix`. It works alongside a narrow prefix, so still set `subject_prefix` to the full role ARN, `arn:aws:iam::<account>:role/<role-name>`, with no trailing `*`. The account check can't separate roles within one account, and a prefix ending in `role/*` matches all of them.